The `.env` file of "S2S OAuth with Redis Caching (Production Pattern)", an example in the oauth skill of the partner-built Zoom plugin in the anthropics/knowledge-work-plugins repository, holds five variables. Three identify the Zoom Server-to-Server (S2S) OAuth app: `ZOOM_ACCOUNT_ID`, `ZOOM_CLIENT_ID` and `ZOOM_CLIENT_SECRET`. `REDIS_URL` points at the Redis cache, and `PORT` sets the Express server's port to 8080.

```bash
# .env
ZOOM_ACCOUNT_ID=your_account_id
ZOOM_CLIENT_ID=your_client_id
ZOOM_CLIENT_SECRET=your_client_secret
REDIS_URL=redis://YOUR_REDIS_HOST:6379
PORT=8080
```